**Archive action for a compromised MCP tunnel**

**Archive** is an option in a tunnel's three-dot menu under **Organization settings > Tunnels** (https://claude.ai/admin-settings/tunnels) in Claude Enterprise. Selecting it closes the MCP tunnel's connections. In a compromise response, an Owner or Primary Owner takes this action unless the tunnel is already archived, then tells the engineer who runs the tunnel stack. Archiving is permanent, and you add your connectors again afterward with new URLs.